`strict: true` is the tool definition setting that switches on strict tool use in the Claude API. Once a tool carries it, the inputs that a supported model such as `claude-opus-5-6` writes for that tool follow the JSON Schema given in the tool's `input_schema`. The parameters are validated, so the developer's function is called with arguments of the declared types. This guarantee applies to responses whose stop reason is `tool_use`.